**Q: I listed the tools on the commerce-agents storefront-mcp-server and there are no presentation tools and no `load_skill`. I think my setup is broken. Did I miss a step?**

Nothing is broken, because the server serves neither by design. In anthropics/commerce-agents, the presentation tools are declared as custom tools in the agent's manifest, `shopping-agent/agent.yaml` under `shopping-agent/managed-agents/`, and the host application executes them. That is why storefront-mcp-server doesn't offer them. The `load_skill` tool is absent because the Managed Agents platform loads skills itself. What you should see from the server is the set of 13 storefront tools, covering products, cart, preferences and memory, orders, policies and fulfillment options.